Controlling who can use a given workspace on Claude Platform on AWS is done with AWS IAM policies on workspace ARNs, since the platform currently has no way to add or remove users on individual workspaces. AWS IAM likewise handles who belongs to the organization. Developers who would reach for the Admin API for membership should know that parts of that API are not currently offered on Claude Platform on AWS.